**How can I get a list of all the organizations that sit under our parent organization using the Claude Compliance API?**

Send a GET request to the organizations endpoint:

```
GET /v1/compliance/organizations
```

This call lists the organizations under the parent organization. The path has no organization identifier in it, unlike the per-organization endpoints of the Claude Compliance API, such as the ones for users, roles or settings, which each name one organization in the URL. The response type documented for this endpoint is `OrganizationListResponse`, an object that holds information about an organization. If you are looking through the API reference for the data model behind the organization listing, `OrganizationListResponse` is the name to search for.